**I'm new to calling native code from .NET. Does the Zoom plugin for Claude have anything on wrapping a C++ SDK so a C# app can use it?**

Yes. The partner-built Zoom plugin in the GitHub repository anthropics/knowledge-work-plugins includes the UI Integration Guide for Zoom Video SDK Windows, which teaches C++/CLI wrapper patterns for .NET integration. A C++/CLI wrapper is the layer between a native C++ library and a C# app. Four of the numbered patterns are:

- Pattern 3 uses `gcroot<T^>` so native code can call back into managed code.
- Pattern 4 pairs a destructor with a finalizer (`IDisposable`) to guarantee native resource cleanup.
- Pattern 5 converts between managed `String^` and native strings.
- Pattern 6 converts arrays and buffers to pass binary data in both directions.